**On my Mac, Option+T works in Claude Code but Option+P does nothing. Is that a bug?**

Most likely it's a terminal setting. On macOS, the Claude Code shortcuts `Alt+B`, `Alt+F`, `Alt+D`, `Alt+Y`, and `Alt+P`, which you press with the Option key, need Option configured as Meta in your terminal. `Alt+P` is the model switcher, so it falls in that group.

`Option+T`, the toggle for extended thinking, works on macOS without that configuration, which explains the difference you see. Set Option as Meta in your terminal and try again. More generally, Claude Code's keyboard shortcuts may vary by platform and terminal.